**Q: Checklist for a good Claude Cowork prompt?**

A good Claude Cowork prompt does three things:

- **It names the deliverable**, the finished thing you want back, with its format and length. "A one-page brief" is an example.
- **It names the inputs**, meaning which folder, channels, date range and application Claude should use.
- **It names additional specifics or nuances** that Claude needs to get the job done. These include the type of output you want and insights from your own expertise that Claude might not see, such as new locations that a forecast has to account for.

Covering all three is more work than a typical chatbot message, but it moves the back-and-forth to before Claude starts the task.